Finding the application, end user, or conversation behind a request that Anthropic personnel viewed takes a join between two records. One side is a log the developer keeps, pairing such internal metadata with the `id` returned in each Claude Messages API response. The other side arrives later on the Compliance API Activity Feed with the same message ID. The key to match on is `resource_details.id` in the Access Transparency event.